The blind spot of the Compliance API's daily Security posture check concerns attestations that the endpoint response omits on an automatic control. The check compares attestation activities stored in your security information and event management (SIEM) system with the endpoint's current results. If such an attestation has no stored activity, the check cannot discover the gap. Either the response carries no trace of the attestation, or it carries only `status` `failed`, which resembles the status that the automatic check itself gives.